# Authorization and sessions in a Zoom App

A Zoom App is a web app that runs in the browser embedded in the Zoom client. The zoom-apps-sdk skill in the partner-built Zoom plugin (repository anthropics/knowledge-work-plugins) gives three rules for signing users in to such an app and keeping their sessions working.

The first rule concerns which OAuth flow to use. In-Client OAuth is triggered with `zoomSdk.authorize()` and involves no browser redirect, which is why the skill recommends it for the best user experience. The alternative, web OAuth, relies on a web redirect. The skill reserves that flow as a fallback for a single occasion, the initial install from the Marketplace.

The second rule protects the authorization exchange. OAuth includes a parameter named `state`, and the skill says always to validate it in order to prevent CSRF (cross-site request forgery) attacks. Validation has three parts: the app generates a cryptographically random value, stores it, and verifies it when the callback arrives.

The third rule is about cookies. According to the skill, Zoom's embedded browser requires them to carry two settings, `SameSite=None` and `Secure=true`. When those settings are missing, sessions break silently, so a developer gets no error message pointing at the cause.

Each rule guards against a different kind of problem. Choosing `zoomSdk.authorize()` spares the user a redirect, checking `state` defends against CSRF, and the two cookie settings keep sessions intact in the embedded browser.